Sharing code across teams, ending the upkeep of separate versions, and giving new engineers a single familiar language were the aims behind one trading firm's rewrite decision. A large options trading system stood apart because it was in C, while nearly everything else the company ran was C++. Moving that system from C into C++ was the choice Optiver made.